# Troubleshooting an MCP client that uses the Tasks extension

These entries cover Model Context Protocol (MCP) clients that declare `io.modelcontextprotocol/tasks`, the Tasks extension from SEP-2663 (created 2026-04-27, Final status). The extension lets a server reply to `tools/call` with a task handle to poll. The current MCP specification governs any later changes.

**`tasks/result` fails with `-32601`.**
This is correct behavior under protocol version `2026-06-30` with the extension. The method belonged to the experimental `2025-11-25` feature and was removed, and callers MUST get Method Not Found. Poll with `tasks/get` instead; the `Task` shape carries the final result or error.

**The extension is declared, but tasks never activate.**
Check the negotiated protocol version. Under `2025-11-25` the extension is undefined, and servers MUST NOT treat the capability as enabling tasks. Your requests proceed exactly as if you had declared no task capability.

**The version is `2026-06-30`, yet every call returns a plain `CallToolResult`.**
The server is not at fault. One that never elects to create a task is fully compliant with the extension. Adding the old `task` parameter to `CallToolRequest` will not change the outcome, because servers MUST ignore that removed field instead of treating it as an opt-in.

**The client breaks when a call returns a final result instead of a task, or the reverse.**
The bug is in the client. After negotiating the extension, a client MUST handle both shapes, the standard result and the task, for any augmented request. The discriminator `resultType: "task"` marks a task response.